Three edits sit uncommitted in the repository of a genealogy tool that transcribes old parish records with the Claude API: a cache breakpoint on the static prefix, downscaled page images, and a tighter output shape. The developer is tempted to ship them together and compare bills next month.

A Claude API cost-optimization pass splits such work into one diff per lever. The reason is attribution: when levers travel separately, a drop in cost or a drop in quality can be traced to the change that caused it. Each diff that gets measured reports the same two results:

- cost per task, with the expected figure beside the measured one
- whether the pass rate on the eval held or not

If smaller images saved money but faded handwriting started failing, the pass-rate line on that one diff would show it.